June 30, 2027 is the sign-up deadline for a full year of free access under Anthropic's program for US K-12 educators and districts. That free year comes with extra usage limits, listed prices leave out any applicable tax, and Anthropic may change prices and plans at its discretion. These terms belong to Claude for Teachers.